Rocket, the website generator built on Claude, started with a focus on depth. Its team of 35 engineers worked on producing complete, multi-page websites from a single prompt instead of making users refine their way to a finished product. Early user feedback validated the approach and also exposed a gap in visual quality. In Anthropic's case study, CEO and co-founder Vishal Virani described the constant feedback as "our solutioning is good, but the designs look outdated."